Rate limits for Fable and Mythos models fall into three groups. Claude Fable 5.2 has a limit of its own. Claude Fable 5.1 and Claude Fable 5 draw on one shared pool. Claude Mythos 5.2, Claude Mythos 5.1 and Claude Mythos 5 all count toward a single combined limit. Priority Tier is unavailable on both Claude Fable 5.2 and Claude Fable 5.1.